An app that runs on iOS or macOS can send its requests to Claude directly from the device. Among the ways to authenticate to the Claude API, the one chosen for code running in such an app is App Attest. Using it involves registering the app, and the credential it yields is a short-lived access token for a single workspace, not an API key.